The Organization page in the Claude Console is where a tax or VAT ID is added or updated once the organization already exists. The procedure has four steps:

1. Log in to the API Console account.
2. Open the Organization page at platform.claude.com/settings/organization.
3. Enter the tax or VAT ID, or modify the existing one.
4. Click "Save changes" when finished.